A question about whether Common Room sourced or influenced some pipeline, how a play or a rep affected deals, or what belongs in a QBR/EBR value report is about outcomes as well as activity. A question about activity only is a different kind. The Common Room plugin for Claude splits these between two skills: activity-only questions go to manager-report, while ROI and attribution questions go to roi-attribution.